Grace administers workplace software for a large retailer. Her colleagues will be asking Claude questions in Slack channels that draw on their own calendars and drives, and she asks whether she can make checking a reply before it posts the rule for all of them, instead of leaving it to each individual.

Anthropic said on September 24, 2026 that admins on Enterprise plans will be able to require review for everyone in Claude Tag (beta), its product for adding Claude to a Slack channel. The review applies to responses that use personal connectors, the tools a user has connected to their own Claude account. Otherwise each user chooses between reviewing every response before it posts and auto mode, which posts automatically unless Claude determines that sensitive content needs review. The control was described as upcoming: personal connectors were rolling out on Team plans, with Enterprise to follow.